Availability of service tiers on the Claude API is limited to select models. Through the Messages API, the legacy feature is available on seven: Claude Fable 5, Claude Opus 4.8, Claude Opus 4.7, Claude Opus 4.6, Claude Opus 4.5, Claude Sonnet 4.6, and Claude Haiku 4.5. Managed Agents does not have service tiers. Even on a listed model, Priority Tier needs a capacity commitment, and those commitments can no longer be purchased.